**Surfacing Zoom's error message when a request fails**

When listing or deleting Zoom meetings goes wrong, the caller gets an exception that carries the message from Zoom's error response. That is the pattern in the meeting-lifecycle Node.js code of the partner-built Zoom plugin in anthropics/knowledge-work-plugins. The response body is parsed as JSON, and its `message` field is placed after a prefix such as "Failed to list meetings:" or "Failed to delete meeting:". The trigger for this path is a check on `response.ok`, shown here for listing:

```javascript
if (!response.ok) {
  const error = await response.json();
  throw new Error(`Failed to list meetings: ${error.message}`);
}
```